**Q: Some of the AI experiments I planned might need material I've decided not to share with Claude. Do I have to drop those?**

Not necessarily, because an openly available substitute may let you run them. In the Claude Academy course AI Fluency for Scientists (beta), the request that creates your "experiments" file, a table for tracking five experiments, ends with this instruction:

```
Tell me if any experiment needs material that my sharing rules say not to share, and suggest an openly available substitute.
```

"Sharing rules" refers to your own file of rules about what you are comfortable giving an AI, which you add to your folder earlier in the same chat. The instruction asks Claude both to flag the conflict and to propose a replacement.